**Flagged message items: metadata only, right?**

*I figured the review items in the Safety Cases API are just IDs and labels, scoped to one workspace. We use Claude Models on Google Cloud (Anthropic managed).*

Both assumptions are off. The IAM permission `complianceReviewItems.get` authorizes reading the prompts and responses of flagged messages, through this route:

```
GET /v1/compliance/review/items/{id}
```

Its scope is the whole organization: a holder can read flagged content from every workspace. `roles/claude.admin` is the one predefined role that includes it.

Logging deserves attention here as well. Google Cloud records these reads in Data Access logs, which stay off until someone turns them on. With the default setting, you have no Data Access entry showing who read a flagged prompt or response.